**Reading the vector for each product description**

A shop wants a numerical representation of two product descriptions. Sent to Voyage AI's `voyage-4` model from Python, the pair comes back as two vectors with 1024 floats apiece. Index 0 holds the first description's vector and index 1 holds the second's:

```python
import voyageai

vo = voyageai.Client()
texts = ["Waterproof hiking boots", "Ceramic coffee mug"]

result = vo.embed(texts, model="voyage-4", input_type="document")
boots = result.embeddings[0]
mug = result.embeddings[1]
```

The list is `result.embeddings`, and the `voyageai.Client` method that produces it is `embed()`, which takes a few further arguments besides those shown.